**Am I remembering correctly that claude-code-action has a four-step ladder of penalties for conduct violations?**

Yes, there are four levels. The Code of Conduct of Anthropic's anthropics/claude-code-action repository calls them the Community Impact Guidelines, and community leaders follow them when determining the consequences for any action that they deem a violation. In order, the levels are 1. Correction, 2. Warning, 3. Temporary Ban and 4. Permanent Ban. Each level is written as a pair: a "Community Impact" that describes the kind of behavior it covers, and a "Consequence" that describes what follows for the person responsible.